**Decision guide: which cell to re-probe after the prompt climb**

In an eval-driven cost-reduction search for a Claude-powered app, a cell is one pairing of a model tier and an effort level, and the incumbent is the configuration currently chosen. Step 4 takes place once prompt tuning on the frozen model is finished.

**Should a cheaper cell that already failed be tried again?** Yes, one of them. The earlier walk over the grid judged those cells under the old prompt, and that judgment lapses once the prompt changes. In one measured migration, the mid tier at low effort scored 0.64 with the dated prompt and 0.98 after a cleanup driven by transcripts from the frozen model.

**Which cell?** Move "down-left" by one step, in one of two ways:

- keep the model and drop effort one notch, or
- drop one model tier and keep the effort level that just passed.

**What happens next?**

| Re-probe result | Action |
|---|---|
| Passes and costs less than the incumbent | It becomes the configuration that the final confirm tests |
| Anything else | The incumbent stands |

The probe is limited to a single cell and does not restart the grid search.

**Would the early prompt audit have rescued the cell anyway?** That is untested. The 0.98 came from the round-3 transcript-driven cleanup, a heavier intervention than the mechanical audit done in Step 1 before the grid walk. An earlier program saw audited cells score far above swap-only cells on the same eval, which suggests the audit recovers much of the gap. For this particular re-probe, that evidence counts as suggestive and not as a measurement.